**Q: Checklist for "clearly defined roles" on Anthropic's human-agent teams?**

Anthropic's article "Building effective human-agent teams," dated June 24, 2026, gives four items. The first is an agreed-upon task set, in which the team's humans and its agents agree on who does what. The second is that humans and agents work in the same shared threads, so anyone can pick up where anyone else left off. Third, both humans and agents have access to the right tools to accomplish their respective jobs. The fourth item is descriptions of the agents' roles and scopes. These belong to the article's Lesson 2, on giving every human and agent a defined role.